On the request timelines for an online pharmacy's product search, the database and cache calls appear as neat bars, but the call to Claude is an unexplained gap. The Rust developer has been filling it with hand-written stopwatch code around every `client.messages().create(params)`.

The application already uses OpenTelemetry, so the Anthropic Rust SDK (in beta) can report those calls itself. Its `opentelemetry-0_33` Cargo feature, an optional part of the `anthropic` crate, adds OpenTelemetry spans. A span is the trace record of one operation, and the SDK emits one for each request.

```bash
cargo add anthropic --features opentelemetry-0_33
```

The spans go to the tracer provider that the application registers, so registering one remains the application's job. The `telemetry` entry in the reference at https://docs.rs/anthropic shows the setup. Logging is separate: the SDK logs through the `tracing` crate.